Luis, a bookkeeper, spent weeks on a Claude Cowork task that ran only on his own computer, and over that time it came to remember how he names client ledgers. His Pro account now has the new Claude experience that merges Cowork and chat. He opens a fresh conversation expecting Claude to know the naming scheme already, and it doesn't.

The explanation is where that memory lives. In the merged experience, memory from Cowork tasks that ran only on a person's computer stays with those tasks. Luis's existing Cowork tasks carried over and open as they did before, so he can find the ledger task by name in Recents and continue there. The new experience is available on Pro, Max, and Ultra plans, and on Team and Enterprise plans where Chat and Cowork unified is turned on.